**My connector URL ends in `/mcp`. Does that mean the Claude Enterprise MCP tunnel only exposes that one path on my server?**

It does not. A tunnel route maps a name to an internal host and port with no path, and it exposes each path served there. Take this route:

```yaml
docs: http://docs-mcp.example.corp:8080
```

Every path on `docs-mcp.example.corp` at port 8080 becomes reachable, whatever path the connector URL happens to end with.

The audience is also wider than you might expect. Those paths are exposed to Claude and to any process able to reach the tunnel's proxy. Before adding a route, review what else that host serves on the same port, and route only to MCP servers that require OAuth or, where sign-in needs it, to their authorization server.